Annotating a Python driver for Claude's beta browser toolset takes imports from three modules of the Anthropic SDK. The inputs that describe an action, `BetaBrowserNavigateInput`, `BetaBrowserScreenshotInput`, and `BetaBrowserLeftClickInput`, come from `anthropic.types.beta`, along with `BetaBrowserStateTabEntryParam` for tab entries. Results, state, and contexts (`BetaBrowserNavigateResult`, `BetaScreenshotResult`, `BetaBrowserState`, `BetaToolsetCallContext`, `BetaURLContext`) come from `anthropic.tools.browser`. The exception a URL policy raises to refuse a URL, `ToolError`, is imported from `anthropic.tools`.

```python
from anthropic.tools import ToolError
from anthropic.tools.browser import BetaScreenshotResult, BetaToolsetCallContext
from anthropic.types.beta import BetaBrowserScreenshotInput
```